After editing a Claude artifact that is installed as a desktop app, a user will see permission requests they already approved come back. That happens because approval is tied to one version, and every update, whoever made it, prompts again. Refusals don't reset this way and hold until the user changes them. Code pulled in from another site is the exception to watch, since it can change with no fresh prompt. These rules govern "Allow" and "Don't allow" in Install as app, a beta feature of Claude Desktop.